**Q: Does removing the old install in a Claude Enterprise MCP tunnel certificate option change always include revoking its CA?**

Revocation is conditional. During the removal, an Owner (Owner or Primary Owner) revokes the first install's certificate authority (CA) only if nothing else uses it. Revoking a CA that is in use makes requests fail, so check what still depends on it.

The rule is the same for both timings: early removal before the second install is set up, and normal removal after the second install passes the setup page's tool call test. In both cases, run the removal with the first install's own install name and directory, which differ from the second install's.